The marketing director at a furniture retailer asks Owen, a systems administrator, to change what her team is allowed to do in Claude. The same people should stay on the team; only their permissions need adjusting. Owen opens Okta, where he usually manages that team, and finds nothing relevant.

The place for this change in Claude Enterprise is Organization settings. It holds most of the administrative controls: groups and roles, connectors, governance, spend, and visibility. An admin goes there to change what a group is allowed to do.

Owen should edit the marketing group's permissions in Organization settings, using an account whose role permits it, since roles gate every action there. Two things are handled elsewhere: if groups sync, membership is changed in the identity provider, and API access is managed in Claude Console.